**When an interactive slash command shows no questions**

If a Claude Code slash command is meant to prompt the user and nothing shows up, three things are worth inspecting. The options array should hold 2-4 items, the question should be in the correct format, and the command's `allowed-tools` frontmatter should list AskUserQuestion, the tool that asks the questions.

```markdown
---
description: Interactive setup command
allowed-tools: AskUserQuestion, Write
---
```

These checks come from the troubleshooting guide in `interactive-commands.md`, a reference of the command-development skill in the plugin-dev plugin of anthropics/claude-plugins-official.